The Development Partner Program, under which eligible organizations voluntarily share Claude Code sessions with Anthropic, serves three purposes. The shared sessions help Anthropic enhance Claude's coding capabilities across all users, improve its models on the basis of actual developer workflows, and advance the field of AI-assisted coding. Participation is optional, and the program is unavailable to accounts on a zero data retention agreement.